"It does not understand our codebase conventions" is a complaint with a two-step remedy in Claude Code. The team's conventions, the commands that run its tests and the directories to stay out of need to be written down in a file for Claude. First, run the `/init` command, which creates that file from the repository. Second, add those team-specific details to it. The resulting file is named `CLAUDE.md`.